**`--use-anthropic-gh` on the Claude Code self-hosted runner**

`--use-anthropic-gh true` turns on the built-in `gh api` of Claude Code's self-hosted runner. It matters because Claude Code 2.1.328 changed that built-in `gh api` to be off by default in one situation: where settings guard Claude's GitHub tools by name.

```
--use-anthropic-gh true
```